Keeping a project status page current does not change its address or require naming the project's sources again. In any later session, the phrase "refresh the artifact" triggers a fresh gathering of live state, a redeploy to the same URL, and a brief reply summarizing the changes. This works because Anthropic's project-artifact plugin remembers the sources and the published URL.